Trading cost against quality in a Claude API request from Java involves two settings working together. The first is adaptive thinking, which lets Claude 4.6+ models choose their amount of thinking dynamically. The second is an effort level, chosen from `LOW`, `MEDIUM`, `HIGH`, `XHIGH` or `MAX`. Those constants belong to `OutputConfig.Effort` in the Claude Java SDK.

```java
MessageCreateParams params = MessageCreateParams.builder()
    .model("claude-opus-5-6")
    .maxTokens(16000L)
    .thinking(ThinkingConfigAdaptive.builder().build())
    .outputConfig(OutputConfig.builder().effort(OutputConfig.Effort.LOW).build())
    .addUserMessage("What is 27 * 453?")
    .build();
```